**Bullets are working for me in the `docx` JavaScript library. What changes if I want a list that goes 1., 2., 3. instead?**

Two fields of the level change: set `format: LevelFormat.DECIMAL` and `text: "%1."`. The definition still goes in the Document's `numbering` config, under its own `reference` name. The example in the docx skill tutorial (docx-js.md), part of the resume-generator demo in anthropics/claude-agent-sdk-demos, also gives the level left alignment and an indent of `left: 720, hanging: 360`, the same values it uses for its bullet list:

```javascript
{ reference: "first-numbered-list",
  levels: [{ level: 0, format: LevelFormat.DECIMAL, text: "%1.", alignment: AlignmentType.LEFT,
    style: { paragraph: { indent: { left: 720, hanging: 360 } } } }] }
```

Paragraphs join this list by naming `"first-numbered-list"` in their `numbering` option.